Services written in several languages each need their own client edit when they switch from Claude Models on Google Cloud (Google managed) to Claude Models on Google Cloud (Anthropic managed). The old name comes first in each line:

- A Rust service drops `vertex::ClientBuilder` for `google_cloud::Client`.
- A Ruby service drops `Anthropic::VertexClient` for `Anthropic::GoogleCloudClient`.
- A PHP service drops `Anthropic\Vertex\Client` for `Anthropic\GoogleCloud\Client`.
- A Java service drops `VertexBackend` for `GoogleCloudBackend`.
- A Go service drops `vertex.WithGoogleAuth()` for `googlecloud.NewClient()`.
- A C# service drops `AnthropicVertexClient` for `AnthropicGoogleCloudClient`.